# Code review: the `model` field of an agent on Amazon Bedrock

A pull request adds this body for `POST /anthropic/v1/agents`, the beta Claude Managed Agents endpoint that creates an agent on Amazon Bedrock:

```json
{
  "model": "claude-sonnet-5-5",
  "name": "Log triage"
}
```

**Comment 1.** The body is incomplete. Three fields are required, namely `execution_identity`, `model` and `name`, and the first is absent. The request sends no `anthropic-version` or `anthropic-beta` header, which is acceptable because both are optional.

**Comment 2.** Amazon Bedrock answers a bare Claude model name with a 400 error. Changing it to `anthropic.claude-sonnet-5-5` would fail the same way, since that ID lacks a geography prefix, and an inference profile ARN is refused too. The accepted value is an inference profile ID. Pick its prefix deliberately, because `us.`, `eu.`, `global.` and the like determine where the model runs.

**Comment 3.** The pull request wants to control how hard Claude works on each inference call. That setting is `effort`, and it lives in the object form of `model`, next to an `id` of 1 to 256 characters.

```json
{
  "execution_identity": {"type": "aws_role", "role_arn": "<role ARN>"},
  "model": {"id": "us.anthropic.claude-sonnet-5-5", "effort": "high"},
  "name": "Log triage"
}
```

A bare level string such as `"low"`, `"medium"` or `"high"` is valid, and so is the object `{"type": "high"}`.

**Comment 4.** Note what happens when `effort` is left out. The model's default level applies, provided the model has one. An agent update is a special case: if it omits `effort` and sends the stored model ID, the stored level is kept, as long as the model still accepts that level.